**Q: I mostly use Claude Code through the desktop app and Remote Control. I assumed `/advisor` was out of reach there, and `/reload-plugins` too. Still the case?**

Claude Code 2.1.260 (September 3, 2026) addressed both. It added a text form of `/advisor` for the desktop app, Remote Control and other headless sessions, meaning sessions run with `-p` or through the Agent SDK. The text form has three spellings:

```
/advisor
/advisor <model>
/advisor off
```

That release also added `/reload-plugins` to headless sessions, so the command appears in the Claude Code Desktop command list and in the SDK command list. If you don't see these, check that you are running 2.1.260 or later.